**Q: How do I tell Claude Code which models to try when my main one is down? Ideally I'd set it once.**

Configure a fallback chain. For a single session, pass a comma-separated list to `--fallback-model`:

```bash
claude --fallback-model sonnet,haiku
```

To keep the chain across sessions, which is what you're after, put `fallbackModel` in your settings as an array:

```json
{
  "fallbackModel": ["claude-sonnet-5", "claude-haiku-5-5"]
}
```

If both are present, the flag wins over the setting. Every entry can be either a model name or an alias, and `"default"` expands to the default model. Claude Code tries the entries in order and keeps at most three after removing duplicates.